**Q: Users complain about the delay before the very first reply in a new chat. Would Claude API message threads fix it?**

No. A message thread works by letting calls after a conversation's first send only their new messages, so the opening call has nothing to leave out. A wait measured on a task's first call won't move.

The same logic rules out other cases. A task made of one call never reaches a second request. Code that rebuilds the conversation history, instead of appending to it, can't benefit either. And even on later calls, a short prompt gives the thread little to omit, so the effect is typically too small to tell. Threads suit many calls over a growing, append-only history with something heavy to skip uploading.